`browser_toolset_20260801` is the type of the `tools` array entry that gives Claude the browser use toolset in an InvokeModel request on Amazon Bedrock (`bedrock-runtime`). Its sibling, `computer_toolset_20260801`, is added to `tools` the same way and enables the computer use toolset. Only select Claude models accept these toolsets on this endpoint, and the list of supported models is the same for both, so checking one toolset's availability answers the question for the other.